**A small fixed cost against large variable savings**

Starting a container and generating a script cost a little each time Claude handles tools through code. On the other side sit large reductions in tokens spent on tool results and in round trips through the model. Which side wins depends on the shape of the workload. A team that cannot predict the outcome should run representative traffic both ways, once with `allowed_callers` on its tools and once without, and compare billed input tokens before enabling it widely. This trade defines programmatic tool calling on the Claude API, which requires code execution `code_execution_20260120` or newer.